To learn whether an MCP server actually starts, Claude Code offers one check in the terminal and one inside a session. From the terminal, a connection attempt against all your servers reports a ready server as `✔ Connected`, one that didn't start as `✘ Failed to connect`, and a project server awaiting your approval as `⏸ Pending approval`. The command for that is `claude mcp list`. During a session, you can see ✔ for connected servers and ✘ for failed ones by entering `/mcp`.